Declining a cookbook idea in the Claude Cookbooks repository calls for a polite explanation and a redirect to appropriate resources. The sample wording tells the proposer that the repository focuses on showcasing Claude's native API capabilities, and suggests thinking about which specific Claude features to demonstrate rather than translating patterns from external frameworks. A promising idea is met with interest, plus clarifying questions where they are needed. Both replies are prescribed by the review-issue command, `.claude/commands/review-issue.md`, in anthropics/claude-cookbooks.